# Review notes: correcting an internal handbook entry on Claude and AWS

A colleague drafted four lines for a company handbook that covers Claude in Amazon Bedrock and Claude via AWS AI Factories. Each line needs a correction.

**Draft line 1: "For service issues with Claude via AWS AI Factories, write to Anthropic."**

The recipient is wrong. Service issues on AWS AI Factories are handled by AWS Support or the AWS account team, and the line should name those two contacts.

**Draft line 2: "The AWS account team answers everything else about AWS AI Factories."**

This overreaches. When an AWS AI Factories customer has a question about its Anthropic agreement, the Anthropic account team is the contact. Replace the line with that rule.

**Draft line 3: "Request Amazon Bedrock refunds from our Anthropic relationship manager."**

Two things are missing. First, the handbook must say that usage of Claude through Amazon Bedrock is non-refundable. Second, reaching out to an Anthropic relationship manager for additional assistance is an option for customers that have both a private offer and a direct contract with Anthropic covering their Bedrock usage. Confirm that both conditions hold before keeping the mention, and word it as assistance.

**Draft line 4: "Anthropic registers for Japanese Consumption Tax in FY2026."**

The draft turns an earliest date into a fixed one. For Japanese customers on Bedrock, registration follows an event: Anthropic exceeding the legal thresholds and so becoming a Japanese Consumption Taxpayer. Suggested wording: "Anthropic will register for Japanese Consumption Tax once it exceeds the legal thresholds, at the earliest as of FY2026."